PowerPoint creation is one use of file creation, the Claude app feature that lets Claude produce files directly. Claude can convert a document into slide format, organize research into a presentation, or transform notes into a deck. It gets the presentation started by summarizing the material and translating it to slides. The finishing work stays with the user, who edits the deck directly to format, polish and finalize it.